Exporting projects from the new projects experience, in which Claude runs the work in remote sessions, uses the Compliance API endpoints that serve other claude.ai projects. One difference is that attachments are ordered by file path rather than `created_at`. Projects bundle attached files or text documents, knowledge base content, and custom instructions with related chats. For Claude Enterprise organizations, the endpoints exposing them are Get project details, List projects, Get project document content, and List project attachments.